**Once my `pause_turn` retry helper returns, Claude's turn is guaranteed to be finished, correct?**

Not when the helper has a request cap. `pause_turn` is the stop reason that the Claude Messages API gives when a server-tool loop reaches its iteration limit. A loop written as `for _ in range(max_requests):` with `max_requests=5` has two exits. It returns early when a response isn't paused, and it returns the last response when all five requests are used up. In the second case, `stop_reason` can still be `pause_turn`, so test the result in your Python code:

```python
response = handle_server_tool_conversation(client, user_query, tools, max_requests=5)
if response.stop_reason == "pause_turn":
    print("Still paused after 5 requests")
```

Here `handle_server_tool_conversation` is your capped retry function.